**Q: I've used the raw Video SDK for years. I assume that once I adopt Zoom's UI Toolkit, the SDK client is sealed away and I can't query anything about the call.**

That assumption is mistaken. The Zoom Video SDK UI Toolkit exposes `getClient()`, which returns the underlying Video SDK client. It is one of five information methods listed by the ui-toolkit skill of the Zoom plugin in Anthropic's knowledge-work-plugins repository. The rest cover the call itself and the library: `getSessionInfo()` gets the session details, `getCurrentUserInfo()` gets the current user, `getAllUser()` gets all participants, and `version()` gets version info. Note that the participants method is spelled `getAllUser()`, in the singular.